**Continuing a tool loop without touching Claude's thinking**

Unchanged first, appended second: that ordering describes the follow-up request after Claude calls a tool on the Claude API. The application includes the complete assistant message just as it was received, and only then adds the `tool_result` block that holds the tool's output. Code that alters the assistant's thinking blocks along the way gets a 400 `invalid_request_error` instead of a reply. The text to look for in that error is `` `thinking` or `redacted_thinking` blocks in the latest assistant message cannot be modified ``, and seeing it is the cue to remove whatever step edits those blocks.